In a Unity app for remote fitness classes, built on the Zoom Video SDK, video tiles sometimes show the wrong person after someone's connection drops or a user swaps headsets. The developer who maintains it wants to know how the state should be organized.

The event and state check in the Video SDK Unity runbook, from the partner-built Zoom plugin in Anthropic's knowledge-work-plugins repository, gives three rules. Participant state is kept keyed by user/session IDs. Subscribe and unsubscribe transitions are reconciled for video, audio and share streams. Reconnect and device-change events are treated as first-class state transitions.

She reviews her code against each rule: what her participant records are keyed by, whether all three stream types are reconciled, and whether a dropped connection or a swapped headset is handled as a state transition of its own.